**I like LINQ. Can I filter a Claude response in C# down to only the text, or only the reasoning, without an if/else chain?**

Yes, provided you unwrap first. Each item in `response.Content` from the Anthropic C# SDK is a `ContentBlock`, a union wrapper around one of several block types. Its `.Value` property returns the variant object inside, and `OfType<T>` then keeps the type you want:

```csharp
foreach (var text in response.Content.Select(b => b.Value).OfType<TextBlock>())
{
    Console.WriteLine(text.Text);
}
```

Swapping the type argument extracts thinking blocks, which carry Claude's reasoning:

```csharp
var thinking = response.Content.Select(b => b.Value).OfType<ThinkingBlock>();
```

Here `response` is the result of `await client.Messages.Create(...)`. Add `using System.Linq;` if your project does not enable `ImplicitUsings`.